False positives in automated pull request review can be reduced with customizable filtering rules. A team can also match the review to its security policies: it can set rules specific to its codebase and adjust the sensitivity level for different types of vulnerability. These customization options belong to the GitHub action that runs Claude Code's automated security reviews on newly opened pull requests.